After an administrator at a construction company turned on **Omit resource parameter** to fix a sign-in error, the project-tracking server vanished from everyone's Claude Desktop. The entry's **Scope** was `openid offline_access`.

Claude Desktop doesn't load a managed MCP server entry that misses any of this setting's requirements. The server doesn't appear, and `main.log` records `managedMcpServers entry "<name>" dropped` with the reason. With the setting **On**, the entry needs all of the following:

- **Client ID**
- **Scope** with at least one scope besides `openid`, `profile`, `email`, `address`, `phone` and `offline_access`
- **Tenant ID**, a single **Authorization server** entry, or **Authorization URL** and **Token URL** with **Authorization server** empty

Both of her scopes are on the excluded list. She adds a scope of this server's own API, because Claude Desktop doesn't check which API a scope belongs to.